Reading over her new revenue-query instructions one more time tells the developer at a ski resort's lift-pass system nothing about whether they work. She needs a trial.

For a new Agent Skill on Claude Platform, the trial uses Claude B: a fresh Claude instance with the Skill loaded, separate from Claude A, the instance that helped write it. She gives Claude B related use cases and watches for three things. Does it find the right information? Does it apply the rules correctly? Does it handle the task successfully?

If Claude B struggles or misses something, she returns to Claude A with the specific failure. Suppose a fourth-quarter report covers the wrong period. Her message could read:

```text
When Claude used this Skill, it forgot to filter by date for Q4. Should we add a section about date filtering patterns?
```